**Q: Our repo is mid-release and must not be touched. Can I still get advice from `/claude-api latency-optimize` without edits?**

Yes. Editing permission comes only from asking for changes, and four kinds of invocation don't grant it: the bare subcommand with no request text, a question, a request for links, and an explicit "change nothing".

```
/claude-api latency-optimize change nothing, but tell me what you would try
```

In those cases your Claude API project's files aren't edited. Where there's a change worth making, the diff is described and offered to you, and you decide whether to accept it. Watch your phrasing, though: "make it faster" or an idea to try counts as a yes to editing the working tree.